An unauthenticated request with no warning from the tool is possible on releases of the Anthropic CLI (`ant`) older than 2.17.0. It happens when the profile you asked for by name is missing and nothing else supplies a credential: no key, no token, no federation variables, no platform settings. Those releases silently drop the unknown name and never turn to the active login profile, so the call reaches the Claude API carrying nothing. The thing to check is the value of `ANTHROPIC_PROFILE`, compared against the output of `ant profile list`.